A technical writer, Nadia, asks Claude Code for long explanations of unfamiliar code. She used to stare at an empty screen until a whole paragraph landed at once, and on her hotel Wi-Fi she sometimes got "Connection closed while thinking" instead of an answer.

Claude Code 2.1.181 addressed both complaints. Streaming of long paragraphs was improved so that text appears line by line instead of waiting for the first line break, which lets Nadia start reading before a paragraph is finished. Auto-retry was improved too: when the API connection drops mid-thinking, Claude Code now retries automatically instead of showing "Connection closed while thinking". The same release also upgraded the Bun runtime bundled with Claude Code to version 1.4. Updating to 2.1.181 or later brings Nadia these changes.